**Beta header for non-English Claude requests?**

*Pretty sure foreign-language support needs an opt-in header or beta enrollment. Which one? We call both the Messages API and Managed Agents.*

No opt-in is involved. Multilingual support in Claude is always on for the Messages API and always on for Managed Agents. This Python SDK request carries a Spanish question with nothing extra enabled:

```python
import anthropic

client = anthropic.Anthropic()

message = client.messages.create(
    model="claude-opus-5-6",
    max_tokens=1024,
    system="Always respond in Spanish, regardless of the language the user writes in.",
    messages=[{"role": "user", "content": "¿Cómo cambio mi contraseña?"}],
)

print(message.content)
```

The `system` line doesn't activate anything. It fixes the response language, which Claude would otherwise infer from the conversation. Production applications should state that language explicitly.